Update RBAC Group, a beta endpoint of the Claude API, can be called with curl to rename a group. The command below sets the name of the group in `$RBAC_GROUP_ID` to "Engineering". It works only for Claude Enterprise organizations, and it doesn't work on groups with source type `"scim"`, which are provisioned by an identity provider.

```bash
curl https://api.anthropic.com/v1/organizations/rbac_groups/$RBAC_GROUP_ID \
    -H 'Content-Type: application/json' \
    -H 'anthropic-version: 2026-10-21' \
    -H "Authorization: Bearer $ANTHROPIC_API_KEY" \
    -d '{
          "name": "Engineering"
        }'
```